An API key of any type is, by default, the wrong credential for sensitive actions in the Claude Admin API. Sensitive actions are requests that can change who has access to a Claude Console organization, weaken its protections, or move its data, such as `POST /v1/organizations/invites`. A script that sends a key for one of them gets a 403 with the code `api_key_sensitive_actions_disabled`. The one thing that changes this default is the exception for API keys, which an admin turns on. Once it's on, anyone who finds a leaked key can perform those actions as well.